# How to audit a system prompt for Claude Sonnet 5.5: searching and reporting

Two kinds of restrictive instruction can work against a product built on Claude Sonnet 5.5 through the Claude API: those that discourage tools and those that delay updates. In both cases, delete the restriction first and then state the behavior you want.

## Tool use

1. Look for phrases such as "only use tools when strictly necessary" or "minimize tool calls," and take them out. On chat and knowledge-work tasks, Claude Sonnet 5.5 at times answers from what it learned in training even though a web search would catch a changed rule, requirement, or price. This step deserves the most attention in research and support products, whose answers depend on current details.
2. If the model has a search tool, add the following to the system prompt:

```text
Use the search tool to check specifics that may have changed since your training, such as what is allowed, required, or charged, even when you feel confident. For researched work such as a report or a comparison, gather current sources rather than writing from your training knowledge.
```

## Progress updates

3. Remove anything that holds back reporting during a turn of tool calls. A typical example is "hold all findings for the final response."
4. Decide whether you want updates at specific points, and name those points in the system prompt. One possible wording is:

```text
Before your first tool call, write one line on what you are about to do. End with a short recap.
```

Claude Sonnet 5.5 follows instructions of this kind. They pay off most in human-in-the-loop work, where a person follows along and takes part in the task.